**Screenshot plus logs in one Claude Sonnet 5.6 request**

*Users send us a screenshot of the error, and we have big log files. Do I need to transcribe the screenshot first, or use a separate vision model?*

You can skip both steps. Claude Sonnet 5.6 accepts text and images as input, so the screenshot and the log text can go into the same request. Visual understanding is one of the model's typical uses. Its context window is 1M tokens, which is the space you have to work within for the material you send.

The reply from Claude Sonnet 5.6 is text. Expect a written diagnosis or code as the answer, and do not design the feature around receiving an image in return.